**Q: Users say our chat feature feels slow on Claude Opus 5.6. How does Sonnet 5.6 stack up on paper?**

A: Claude Sonnet 5.6 has a comparative latency rating of Fast, while Claude Opus 5.6 is rated Moderate. Sonnet 5.6 also costs half as much: $2 input and $10 output per million tokens, against $4 and $20.

Their other headline specs match:

- 1M-token context window
- 128K max output tokens
- adaptive thinking that is always on
- `medium` default effort on the Claude API
- October 2026 reliable knowledge cutoff

The ratings are relative to the current lineup. The latency your users see also depends on prompt length, output length and thinking effort.